On a server in the back office of a 3D-printing bureau, a small process picks up work for Claude agents and runs it locally. It still uses the administrator's all-access credentials from the first test. That process is a self-hosted sandbox worker, and Claude Platform on AWS has a managed policy sized for it: `AnthropicSelfHostedEnvironmentAccess`, the narrowest managed policy sufficient to run such a worker. Attach it to the principal the worker authenticates as.

The policy grants six named IAM actions: `GetEnvironment`, `ProcessEnvironmentWork`, `GetSession`, `UpdateSession`, `GetSkill` and `CallWithBearerToken`. It contains no `Get*` or `List*` wildcard, unlike `AnthropicReadOnlyAccess`, `AnthropicInferenceAccess` and `AnthropicLimitedAccess`. Like all five managed policies, it applies to `Resource: "*"` and is not tied to one workspace.